Trillions of credit card transaction itemization data points had been too tedious to justify analyzing at Brex, and in October 2025 the company's Data team was getting ready to take on that kind of project. The same team was building agents for specific roles, one of them for RevOps tasks. Brex's Product AI team, for its part, pictured self-updating documentation and context kept decentralized but still accessible. Anthropic described these as plans, not finished work, in its account of the future of Claude Code at Brex.